Nothing crashed, yet a fishing-charter company's agent answered a weather-delay request without rebooking a single trip. The developer's monitor only fires when a turn stops.

The agent signs in to the booking MCP server with a workload authorization grant (Claude Managed Agents, beta, by request), which means it acts under its own identity using a `wag` credential. When authorization fails while connecting to the server, the turn doesn't stop. The session emits a `session.error` event and continues without that server's tools.

The monitor should watch for that event and read its error type:

| Error type | Cause |
| --- | --- |
| `mcp_authentication_failed_error` | The grant or token was refused |
| `mcp_connection_failed_error` | The token endpoint is unavailable |

To try again, send the session another message. After the authorization server refuses a grant, Anthropic backs off before sending another.